After `bundle add anthropic` and `bundle add aws-sdk-core`, a Ruby script can prompt Claude Opus 5.5 through Amazon Bedrock's `bedrock-mantle` endpoint. It loads the library, picks a region such as `us-east-1`, and builds the Ruby SDK's dedicated client for Claude in Amazon Bedrock, `Anthropic::BedrockMantleClient`. The last two lines pull the first text block out of the response and print it.

```ruby
require "anthropic"

client = Anthropic::BedrockMantleClient.new(aws_region: "us-east-1")

message = client.messages.create(
  model: "anthropic.claude-opus-5-5",
  max_tokens: 1024,
  messages: [{role: "user", content: "Explain memoization briefly."}]
)

text_block = message.content.grep(Anthropic::Models::TextBlock).first
puts text_block.text if text_block
```